Whether a span from the Claude API qualifies for zero data retention (ZDR) depends on the feature that generated it, because spans inherit that feature's eligibility. For HIPAA organizations, metadata export is available. Spans from an SDK take a direct route, leaving your environment for your exporter. These terms describe Claude Platform's OpenTelemetry feature, which is itself ZDR eligible, subject to restrictions for Covered Models.